**Two new trust checks showed up for me: Claude Code asked before using a worktree of a submodule, and VS Code wouldn't start a chat in my home folder. Isn't home exempt?**

Your home folder isn't exempt, and both checks trace back to Claude Code 2.1.341, released December 9, 2026. That version changed Claude to ask before it uses a git worktree belonging to another repository that you haven't trusted, and a submodule is an example of such a repository. The same release changed Claude Code chats in VS Code to start only in folders that you trust, a rule that covers the home folder too. You need to trust the folder before a chat can start there.